Pre-warming, a longer cache duration and keep-alives are three caching-related latency levers for a Claude API application, and all three cost money. A lever here means a change that may cut the time a user or caller waits. Because each one is paid, it is weighed against today's cost per task before it is measured, using the price on its current documentation page. If nobody has set a cost limit, the default of no extra cost applies, and a lever that exceeds it is described with its price.